The Nimble plugin for Claude links its two skills together. Agent Builder creates reusable extraction agents, and Web Expert handles one-off fetches, real-time lookups and live research. Any agent built with Agent Builder automatically becomes available to Web Expert. Nimble's listing in the Claude marketplace describes the result as a feedback loop between ad-hoc extraction and repeatable pipelines.